**How long does the `--web` viewer for a Managed Agents session stay available, and do I have to find the URL myself?**

You don't have to hunt for it. With `ant beta:sessions connect <session-id> --web`, the `ant` CLI does two things by default: it prints the URL of the locally served Console session viewer, and it opens your browser. If you would rather open the address yourself, suppress the launch:

```sh
ant beta:sessions connect sesn_011CZkZAtmR3yMPDzynEDxu7 --web --no-browser
```

The local server on `127.0.0.1` has a simple lifetime: it runs until you press Ctrl+C in the terminal where you started it. The printed URL is shorter-lived, since it works once and only within two minutes, which matters most when you open it by hand.